A change gets refused, an expected control is missing, or an error code appears while you work with Enterprise Frontier Safeguards (EFS), which is in beta on Claude Platform. If your company delivers Claude to its own customers, all three situations lead to the same place: the EFS guide for platforms titled "Troubleshooting," which covers each of them.